After a wedding dress studio moved its fitting assistant to the `cma-sandboxes` Helm chart, workers stayed with quiet conversations far longer than they had in testing. Nothing is broken. In Claude Managed Agents (beta), a self-hosted worker finishes with a session in three cases: the session ends, its work item is stopped, or the session stays idle for the worker's idle limit. That limit defaults to 60 seconds, but the chart starts its workers with 30 minutes, adjustable through the chart's `sandbox.idleTimeout` setting.

Shortening it does not cut customers off, because hitting the idle limit leaves the session itself open. When a new event such as a user message arrives, the same worker or a different one claims the session, and that worker downloads the attached memory stores again.